To test a new cost export, a developer at an investment research shop tags a chat with a desk code, runs claude.ai Research in it, and checks the report. Part of the cost appears without any desk code, and he starts hunting for a bug in his aggregation.

His code can be correct. The Usage and Cost Analytics API (beta, header `analytics-usage-cost-2026-08-24`) reports chat and session tags as `tags.claude_apps`, and tagged conversations can still add to rows where the value is `null`. A share of every claude.ai Research run's cost lands there, whether or not the chat is tagged. Separately, some usage in a tagged chat or session has no value because the app didn't send the tag along with it.

The export should retain the `null` rows, because leaving them out stops the rows from adding up to the total.